Cyber risk, model risk and IT risk fall within the stated scope of a set of 44 operational-risk functions offered through the Claude marketplace. The same set covers scenario analysis, the loss distribution approach (LDA), and the topics abbreviated AMA, SMA, RCSA, KRI and BEICF. Someone looking for these functions to use with Claude will find them in the plugin named Pyvar Operational Risk, whose page is claude.com/marketplace/plugins/pyvar-operational-risk.